Villagers in an indie video game speak lines written through the Claude API, and nothing can mark a line as passing or failing. The studio still wonders what lower effort, a setting that trades intelligence for cost, would save.

An effort sweep can run on cost alone. It uses the same matrix of tasks and effort settings as a normal sweep, with the pass-rate column removed. For each task, the outputs from every effort setting are laid side by side, so the game's writer can read the blacksmith's line at each level and judge the quality personally.

The report states plainly that it was a cost-only run, and no grader is invented to fill the gap. Effort is a tradeoff lever, so the change itself remains a proposal until an eval exists.